An enabled `async_tools` setting, which allows work to continue while tool calls run, covers three kinds of thread in a Claude Managed Agents session: the primary thread, subagents and the threads of workflow runs. Calls from any of these that are waiting reach the session stream as they come. Two kinds of thread fall outside the setting, namely an advisor's thread and an outcome evaluation's thread.